`company-profile.md` is the shared profile file in Anthropic's claude-for-legal repository. It carries company name, industry, jurisdictions, practice setting and stage for all 12 plugins, and it lives at `~/.claude/plugins/config/claude-for-legal/company-profile.md`. When a user changes one of those values through the regulatory-legal plugin's customize skill, Claude is to write to that file and note: "This change affects all 12 plugins — any plugin that reads your jurisdiction footprint now sees [new value]."